`GIT_SSH_COMMAND` and `GIT_ASKPASS`, set in the runner's environment, give git in Claude Code self-hosted runner lifecycle hooks a custom SSH command and a credential prompt program. They are needed on v2.1.280 or later because git in the `checkout` and `post-session` hooks ignores `core.sshCommand` and `core.askPass` from configuration files. Never put a credential in either variable: sessions inherit the runner's environment, so both values also reach the session's own git. Self-hosted environments are in public beta on Team and Enterprise plans.